**Q: When is AskUserQuestion the right call inside a slash command?**

The command-development skill, part of the plugin-dev plugin in `anthropics/claude-plugins-official`, names five situations in which a Claude Code slash command should use AskUserQuestion, the tool that prompts the user with questions and described options:

1. Multiple-choice decisions where the choices need explanations.
2. Complex options that require context before someone can choose.
3. Multi-select scenarios, where the user picks several items.
4. Preference gathering for configuration.
5. Interactive workflows that adapt based on the answers given.

A setup command that asks which features to enable is a multi-select case. A deployment command that asks extra questions only after the user chooses an advanced path is an adaptive workflow.